Anthropic's Claude Science product guide arranges its function and workflow use cases along the research lifecycle. There are three stages, named Discover and plan, Analyze, and Polish and publish. A further category, adjacent document and regulatory work, follows them. That last category belongs to other Claude surfaces, Cowork and Microsoft 365, which the guide notes where the work crosses into document and submission territory.